**Q: What do I need to install to get Claude's built-in browser in Cowork?**

Nothing. The built-in browser in Claude Cowork is Claude's own browser, and it opens in the Claude side panel inside the Cowork desktop app, so there is no extension or separate download to set up. What it does require is that the Claude Desktop app be open and online. If the app is closed or has no connection, Claude can't use the built-in browser. On Team and Enterprise plans, your organization also has to have the Built-in browser setting turned on.